**If I set a long random `MCP_INSPECTOR_API_TOKEN`, is it safe to let other machines reach my Inspector?**

A stronger value doesn't solve that. The MCP Inspector v2 backend injects its API token into the HTML it serves at `GET /`, which is how a reload or a bookmark continues to work. Whoever can load that page can read the token out of it. A token you pin through `MCP_INSPECTOR_API_TOKEN` is disclosed in precisely the same way as a generated one. What counts more is the bind address, since it determines who can load the page in the first place. The default is `127.0.0.1`. For shared access, put an authenticating reverse proxy, an SSH tunnel or a private network in front of the Inspector.